The `modelOverrides` setting in Claude Code, which maps models to provider-specific IDs, accepts only Anthropic model IDs as keys, written as they appear in Anthropic's Models overview. An ID like `claude-opus-4-7` is a valid key. When a model's ID is dated, the key has to carry the date suffix exactly as the Models overview shows it. Claude Code ignores any key it doesn't know, so a mistyped key maps nothing.